Self-hosted Managed Agents under Legacy ZDR is the only exception to a "Not eligible" status for zero data retention (ZDR) on persistent agent memory in Claude Managed Agents. Any other configuration falls outside ZDR eligibility. Sessions in Managed Agents are stateful, with transcripts kept until they are deleted. The feature that this status describes is memory stores, which are in beta and carry agent knowledge from one session to the next.